**`input_schema` on a custom tool in the Claude Messages API**

`input_schema` is a required field of a custom tool definition in the `tools` array of the Claude Messages API. Its value is a JSON Schema (draft 2020-12) object that defines the shape of the `input` your tool accepts and that the model will produce in `tool_use` blocks. The schema's `type` is `"object"`. Two further keys are optional: `properties`, and `required`, which is an array of strings.

```json
"input_schema": {
  "type": "object",
  "properties": {
    "ticker": { "type": "string" }
  },
  "required": ["ticker"]
}
```